Dana runs marketing for a small accounting software firm. She already drafts her ad copy in Claude, and she is tired of switching to another window every time she wants to set up a LinkedIn ad, adjust one that is running, or check how it performed. She asks a colleague whether the whole job can happen in one place.

Her colleague points her to LinkedIn Ads by Markifact, a plugin listed in the Claude marketplace. Its listing opens with the sentence "Create, manage and report on LinkedIn Ads in Claude." Those three verbs match the three tasks Dana keeps leaving Claude to do: making ads, looking after them, and reporting on them. She can find the listing at https://claude.com/marketplace/plugins/linkedin-ads-by-markifact. The listing also states that every change waits for the user's approval, so Dana would still sign off on each one.